An engineering director's company already uses AI in its help desk, and he wonders whether firms in that position also bring it to their programmers. StubHub is one that had started to. At the time of Anthropic's case study on the ticket marketplace, StubHub's engineering team was trialing Claude Code to help developers write, edit and fix code. This was a trial, and customer support remained StubHub's primary use case for Claude. The case study presents the combination as a dual AI approach: one side increases employee productivity, and the other transforms customer experiences. For the director's notes, the accurate summary is that StubHub was expanding Claude's use across the company, with support as the main deployment and Claude Code under trial in engineering.